**Decisions before enforcing Claude Approvals**

Claude Approvals, the GitHub pull request check that reports who still has to approve, calls for three decisions before its policy moves from observe mode to enforcement. First, choose the files that need a person's approval whatever Claude finds, and narrow a rule's `paths` list to them. Second, choose the branches whose merges the check should gate. Third, plan when to change the number of approvals that GitHub requires: do that only after the last step of the switch, which confirms that Approvals blocks a merge.